# Scenario: working in a Claude Docs doc that Claude is still filling in

Marco opens a launch plan in Claude Docs while Claude is still writing it. He works on Windows, so his keys come first here, with the Mac keys in parentheses.

Partway down he sees a line in square brackets, and below it a lone ellipsis (…). Both are placeholders, which stand for sections Claude has not yet written. A placeholder shows as bracketed text, or as an ellipsis if it has no text so far. Two keys act on a selected placeholder. Marco doesn't want the first one, so he selects it and removes it with Backspace. He keeps the second, selects it, and presses Enter (Return) to start a new line beneath it for his own note.

Enter behaves differently on a selected object. Because this is a doc Marco can edit, pressing Enter (Return) with an object selected moves him into that object's controls.

One finished paragraph raises a question, so he selects it and presses Ctrl+Alt+M (Cmd+Option+M) to comment on it. The same shortcut opens an existing comment at the cursor, and Escape closes a comment.

To look through his teammates' comments, Marco presses Escape to leave the text and then Tab until he arrives at them; the comments beside the text sit right before it in keyboard order. Once a comment has focus, so that his key presses go to it, Enter or Space (Return or Space) opens it. The Down arrow and Up arrow keys step to the next and previous comment.